**Claude gave me a great-looking draft after I wrote a very detailed brief. Anything left to do before I use it?**

Yes: review it. Anthropic's AI Fluency Index report (February 2026) calls the moment an AI model produces something good-looking the perfect time to pause and ask three things. Is this accurate? Is anything missing? Does the reasoning hold up? Your situation resembles a pattern in the report's Claude.ai data, where polished outputs coincided with lower rates of critical evaluation even though those users had gone to greater lengths to direct Claude's work at the outset. Directing the work up front and evaluating the result were tracked as different behaviors, and more of the first came with less of the second.